The RED output of nda-review, the NDA triage skill in Anthropic's commercial-legal plugin (claude-for-legal repository), lists each critical issue with an exact quote from the NDA, the specific risk and the playbook position it violates, risk ratings, and a recommended response: use our paper instead, push back with specific language, or walk. The next step is to send the triage to the GC (general counsel) or the escalation person named in the plugin config. The triage must not go to the CLM (contract lifecycle management system) or approvals workflow, and the counterparty must not be told the company will sign.